**503 with `cmek_key_unreachable`: retry or give up? And is it different for batches?**

Retry. The Claude Messages API returns a 503 error with the code `cmek_key_unreachable` when Anthropic can't reach your customer-managed encryption key (CMEK), for example during an outage of your key management service (KMS). These requests can be sent again, and they keep failing only until Anthropic can reach the key.

Batches are different in who does the retrying. The Message Batches API retries such requests for you until your key is available or the batch expires, so you don't need your own retry logic for them while the batch is live. The retries do end at expiry, which matters if the outage outlasts the batch.